**Suspect actuals stay visible but do not outrank geometry**

An estimator using the Claude for Manufacturing plugin needs to locate actuals that probably reflect the standard time rather than real shop time. To make that possible, such rows are not removed, the numbers behind the judgment are printed, and the report spells out the exact flag value to look for on the tab. In quoting, `quote-build` declines to place them higher than an estimate derived from geometry. The flag is `probable_standard`, set by the backflush check in the `data-consolidate` skill.